Over several months, a mobile developer has added instructions and integrations to his Claude Code setup, and he no longer knows how much is loaded before he types a word.

Part of the context is there from the start: the tool definitions, the system prompt, `CLAUDE.md` (the instructions file) and whatever else gets loaded at startup. Running `/context` in a fresh session shows that content. It matters because whatever sits in the context is sent again on every turn.

Lydia Hallie's article "Maximizing the value of your Claude Code sessions" gives three ways to trim it. He can keep `CLAUDE.md` to specific instructions. He can move workflow-specific instructions into skills, which only get loaded when they are used. And if an MCP server is not needed in the current session, he can turn it off with `/mcp`.